# Briefing: The Contributor License Agreement for k12-teacher-skills

**What it is.** The GitHub repository anthropics/k12-teacher-skills holds the source code and evaluation framework for the agent skills included with Claude for Teachers. It also contains a file named CLA.md, titled "Individual Contributor License Agreement ("Agreement") v2.2". The k12-teacher-skills project is owned and managed by Anthropic, PBC, which the agreement calls the "Company".

**Why a signature is required.** Anthropic must have on file a signed Contributor License Agreement (CLA) from each Contributor. The stated purpose is to clarify the intellectual property license that comes with Contributions from any person or entity, and the signature indicates agreement with the license terms.

**Whom it protects.** According to its own text, the agreement is for the protection of the Contributor as well as the protection of Anthropic and its users. It adds that it "does not change your rights to use your own Contributions for any other purpose."

**The exchange.** A signer accepts the terms for Contributions submitted to Anthropic, both present and future ones. In return, Anthropic commits that it shall not use those Contributions in a way that is contrary to the public benefit or inconsistent with its bylaws. The bylaws that count are the ones in effect at the time of the Contribution.

**What stays with the Contributor.** Version 2.2 works by license, and the Contributor reserves all right, title and interest in and to the Contributions. The one exception is the license that the agreement grants, which runs to two groups: Anthropic itself and the recipients of software distributed by Anthropic.